For an internal admin screen at a car-rental company, a front-end developer sketched three views: a form that gives Claude a new service login, a table of existing logins, and a detail panel. She needs a backend call for each.

The Claude Tag API, in beta and limited to Claude Enterprise organizations, covers all three. The logins are credentials in a Claude Tag Bundle, and the paths follow `https://api.anthropic.com/v1/organizations/claude_tag/bundles/{bundle_id}`.

- The form uses `POST /credentials`, which adds the credential and sends it back in the response.
- The table uses `GET /credentials`. The result is a paginated list, so the backend has to handle more than one page.
- The panel uses `GET /credentials/{credential_id}`, which returns that single credential.

Each call needs an Enterprise Admin API key and the Claude Tag API headers.